Channels and Remote Control are two Claude Code features that both act on a local session but serve different purposes. With Remote Control, you are the one driving the session, using claude.ai or the Claude mobile app. Channels instead forward events from non-Claude sources, such as Telegram messages or CI webhooks, into the session so that Claude can react to them. Channels are in research preview and deliver events only while the session is open.